The `/ship` command in Claude Code, which has Claude open a pull request, review it, and work on feedback and failing checks, counts as regular Claude Code usage. This differs from the Claude Ship agents, which are billed on tokens through usage credits, separately from the plan's included usage. Anthropic described both arrangements on November 23, 2026.